A product counsel wants her launch assessments to list sections in a different order. Her teammate wants to restructure the reply sent to people who ask for their data, and a third colleague has just revised the public privacy notice.

Each edit has its own place in the practice profile of the privacy-legal plugin, from Anthropic's claude-for-legal repository. PIA house style, for privacy impact assessments, covers section order, risk scoring, stakeholder framing and when DPIA (data protection impact assessment) triggers apply. DSAR process, for data subject access requests, covers verification, statutory timelines per regime, exemption application and template response structure. Privacy policy commitments are the commitments the privacy notice has made, and `/policy-monitor` watches practice against them.

Any of the three can be changed by running `/privacy-legal:customize` and picking the section.